The `mint-key` subcommand of `cma-server-admin` replaces environment keys that a database restore removed from self-hosted Claude Managed Agents. Workers authenticate with environment keys, and any key created after the backup is gone once the backup is restored. Use the subcommand when a key that you created for your own workers is missing, passing the environment's ID in `-env` and piping in `$ANTHROPIC_API_KEY`:

```bash
echo "$ANTHROPIC_API_KEY" | ./cma-server-admin mint-key \
  -base-url http://127.0.0.1:8400 -env env_01595EKxaaTTGwwY3kyXdtbs -key-file -
```

Give the new key to those workers.